**How many kinds of spending limit does Claude Enterprise have, and can a big individual limit exceed the company total?**

Claude Enterprise has three levels of spend cap. The widest is the organization ceiling, which is the total your organization can draw in a given month. Next come group caps, which are per-member limits that every member of a group inherits. The narrowest is the per-member override, a limit set for one specific person, either above or below their group's number.

A generous individual limit cannot exceed the company total. No group cap and no per-member override lets anyone draw beyond the organization ceiling, however high you set it.